**Making and looking up dreams from TypeScript (beta)**

A new dream comes from POST /v1/dreams, an existing one is fetched at GET /v1/dreams/{dream_id}, and the collection is read at GET /v1/dreams. The first two requests yield a single `BetaDream`, while the collection arrives as a `BetaDreamsPageCursor`. The Anthropic TypeScript SDK maps these, in order, to `create`, `retrieve` and `list` on its beta Dreams resource, `client.beta.dreams`.

```ts
client.beta.dreams.list({ ...params })              // GET /v1/dreams
client.beta.dreams.retrieve(dreamID, { ...params }) // GET /v1/dreams/{dream_id}
client.beta.dreams.create({ ...params })            // POST /v1/dreams
```